Some of the largest companies in the world, working in regulated fields like insurance, legal, healthcare and financial services, have AI products and agents built for them by an outside startup. That startup is Tribe AI, which Anthropic profiled in a customer case study. The profile gives Tribe's industry as software, its company size as startup and its location as North America.